**Review Comments: Draft Plan for Setting Up Claude on Our Team Plan**

These notes respond to four items in the draft. Several involve skills, the folders of instructions, scripts, and resources that Claude loads dynamically for specialized tasks.

**Draft item: "Each person pastes the monthly reporting procedure into custom instructions."**
Please change this. Custom instructions apply broadly to all of a user's conversations, including ones unrelated to reporting. A skill is task-specific and loads only when relevant, which suits a specialized workflow like this one better.

**Draft item: "Alternatively, put the procedure in a project."**
A project holds static background knowledge that is always loaded when a chat starts within it. That fits the reference material for our product launch, so keep the project for that. The reporting steps are a procedure that people need wherever they are working, and skills activate when needed and work everywhere across Claude.

**Draft item: "Email the skill to everyone so they can upload it."**
This is unnecessary. On Team and Enterprise plans, an organization Owner can provision a skill for all users. It then appears in each member's skills list automatically, set as enabled or disabled by default. Everyone gets the approved workflow with no individual uploads or setup. I suggest enabled by default for reporting.

**Draft item: "Build our own skill for making Excel and Word files."**
Drop this. Anthropic creates and maintains skills for enhanced Excel, Word, PowerPoint, and PDF document creation. These Anthropic skills are available to all users, and Claude invokes them on its own when relevant. Our effort belongs in the procedures specific to our company.